Daniel maintains an internal tool that signs outgoing AWS requests. To add a call that registers a KMS key with Claude Platform on AWS, he has to fill in a field for the service name, and he has been guessing at values such as the company name alone.

The value he needs is `aws-external-anthropic`. That is the service name for AWS Signature Version 4 (SigV4), the request-signing scheme used when the beta Create External Key endpoint is called on Claude Platform on AWS. The endpoint creates an external key config, the organization's record of a KMS key that workspaces encrypt their data with.

The string is easy to recall because it also opens the hostname:

```bash
curl https://aws-external-anthropic.$AWS_REGION.api.aws/v1/organizations/external_keys \
    --aws-sigv4 "aws:amz:$AWS_REGION:aws-external-anthropic"
```

This fragment shows only the URL and signing option; the full request also needs credentials, headers and a JSON body.